The double-count rule in the business-pulse skill, part of Anthropic's Small Business plugin, addresses the four places where the pulse report can potentially see revenue: the ledger, a payment processor, a storefront, and a POS (point-of-sale system). It tells Claude to pick one revenue source and say which. According to the skill, summing them inflates the number, sometimes by more than double, and an owner who spots that stops trusting the whole pulse. Its example line names the choice:

```
Revenue — AUD 43,200 MTD (source: Xero; Shopify used for product mix)
```